A podcast-notes tool replays saved conversations against Claude Fable 5.2, and its developer notices that the errors in the saved results are shorter than those she watched scroll by. She suspects truncation.

The difference is deliberate in `drop_block_probe.py`, the first-party Claude API probe for preserved thinking, the check that history preceding a `thinking` block is unchanged. Its `--json` output handles errors in two ways.

For the conversation check's own 400s, the stored text is a reconstruction of their fixed form: the block path, the fixed clause and the first-changed-message diagnostic. The server's line itself is never stored. Every other error is reduced to its type and field path, because API validation messages can echo request values.

The full text still prints on the terminal, so she reads a validation failure's complete wording there.